**FullEnrich: a prospecting plugin in the Claude marketplace**

FullEnrich is a plugin in the Claude marketplace for business-to-business (B2B) prospecting. From within Claude, a user can find B2B contacts and companies, enrich selected contacts with work emails and phone numbers, and export the results as CSV or JSON. Enrichment here means adding those contact details to a person the user has selected. The phone results are not limited to office lines: they can include personal mobile numbers associated with business professionals.

Finding comes first. The plugin offers three search tools, `search_people`, `search_companies` and `search_contact_by_email`, and three list tools, `list_industries`, `list_seniorities` and `list_functions_subfunctions`.

One of FullEnrich's services is called Waterfall Enrichment. It queries third-party contact-data providers in sequence, one after another, and the providers it uses follow the selection that the customer has configured. ContactOut, Wiza and Hunter are among the published provider examples. They are given as examples rather than as a full roster.

Access depends on having a FullEnrich account, and some actions are paid for in credits. Search previews are free. Three kinds of action consume credits: enrichment, reverse email lookup and search exports. A user can therefore preview a search without spending anything, while enriching the contacts found or exporting the search draws on the credit balance.